**How to start the Building blocks code-along**

Anthropic's `anthropics/cwc-workshops` GitHub repository holds materials from Anthropic-run Code with Claude workshops. Its `building-blocks` folder contains six short programs, one per Claude developer platform feature: code execution with the Files API, programmatic tool calling, tool search, the advisor tool, effort, and the memory tool with context editing. The materials are not maintained and do not accept contributions.

**Step 1: Set up once.** Python 3.10 or newer is required.

```bash
git clone https://github.com/anthropics/cwc-workshops
cd cwc-workshops/building-blocks
python3 -m venv .venv && source .venv/bin/activate
pip install -r requirements.txt
export ANTHROPIC_API_KEY=<your workshop key>
python check.py
```

**Step 2: Read the check.** A working setup makes `check.py` print three lines starting with `ok`. When something is wrong, the script says what to do.

**Step 3: Run the first program.**

```bash
python 01_code_execution.py
```

This file uploads a week of stop events as a CSV, mounts it in Anthropic's sandbox and asks a question in English. Claude writes the analysis, Anthropic runs it, and the program returns the output with a short answer. The CSV never passes through the prompt. In the printout, look for the code Claude wrote (marked `>>>`), then what that code printed, then the `container` id on the last line.

**Step 4: Change one line and rerun.** Every program has one line marked `CHANGE ME` near the top. In `01_code_execution.py` the value to edit is `QUESTION`: ask something else about the same file and run it again.

The other five programs follow the same cycle of run, read, change and rerun. Each is a single Python file against the plain Messages API, with no framework and nothing to set up beyond the SDK. Every step stands alone, so any file can be skipped.